Fatima publishes a Claude Code plugin that ships a few color schemes. Nothing in it has changed, and users report no problems, yet her pre-release check has started printing a warning about the manifest, the file that declares what the plugin contains.

The cause is a change in Claude Code 2.1.129, released May 6, 2026. From that version, `themes` and `monitors` in plugin manifests were supposed to be declared under an `"experimental"` key. Top-level declarations still worked, which is why her users noticed nothing, but `claude plugin validate` warned about them. Fatima moves her existing declarations, shown here as `...`, inside that key:

```
"experimental": {
  "themes": ...,
  "monitors": ...
}
```

She then runs `claude plugin validate` again to check the manifest.